**New to hooks here. I copied a callback that reroutes file writes into `/sandbox`. How can I tell it's working?**

Start by swapping the `/sandbox` prefix for a path you can write to, such as `/tmp/sandbox`. In a Claude Agent SDK `PreToolUse` hook, which runs before a tool call, the redirect happens through `updatedInput`. In Python the changed part looks like this, where `original_path` is the Write call's original `file_path`:

```python
"updatedInput": {
    **input_data["tool_input"],
    "file_path": f"/tmp/sandbox{original_path}",
},
```

Make sure the callback is registered under `PreToolUse` in the `hooks` field of your options, then ask the agent to write a file. Look at the Write tool's result in the message stream: it names the path with your sandbox prefix.